**"Encryption key configured." on Claude Enterprise**

**Encryption key configured.** tells a Claude Enterprise administrator that a customer-managed encryption key (CMEK) was added successfully, and **Done** is the next click. The check behind it can run for up to 30 seconds. Its failure counterpart is **The encryption key couldn't be added.**, after which you find the cause and retry. A successfully added Azure Key Vault key protects the data written from that point on.